**Q: Do the sensitivity tables in the dcf-model skill rely on Excel's What-If tool?**

No. The dcf-model skill, a discounted cash flow modeling skill in Anthropic's financial-services repository, defines its sensitivity tables as simple grids with a formula in each cell. It separates them from Excel's Data Table feature (Data → What-If Analysis → Data Table), which it describes as a specific Excel tool that can't be used here. Claude is also told not to leave a placeholder such as this one:

```
"Note: Use Excel Data Table feature (Data → What-If Analysis → Data Table) to populate sensitivity tables."
```

A note like that requires manual intervention from the user. In the skill's view, it means the model is not immediately usable when delivered and is not professional or client-ready.